Priya administers Claude for a retailer. Marketing and finance staff love their add-ons in the browser and in Cowork, but the engineering director wants those account add-ons to stop flowing into developers' terminals. Priya was about to switch everything off for everyone.

A narrower control fits. On a Team or Enterprise plan, she can set `syncClaudeAiPlugins` to `false` in Claude Code managed settings:

```json
{
  "syncClaudeAiPlugins": false
}
```

This stops the plugin sync into the Claude Code command line and into the **Code** tab of Claude Desktop. Plugins stay on in claude.ai and Cowork, so marketing and finance keep working as before.

The alternative she was considering, the switch for plugins and skills under **Policy** in **Organization settings**, reaches much further: members could no longer add or use plugins in claude.ai, and Cowork tasks would start without them.